A DER parser rejects the bytes that a sports statistics site's developer decoded from the last part of a key string. There appears to be something extra in front of the key.

There is. In the Access Transparency transparency log (beta, Claude Platform Compliance API), each `verifier_key` from `GET /v1/compliance/transparency_log/keys` has the form `<origin>+<key_hash>+<base64 key>`, and the base64 part decodes to a type identifier and then the DER-encoded public key. For `ecdsa_p256_sha256`, the identifier is the single byte `0x02`. For `ml_dsa_65`, it is the byte `0xff` followed by the text `axt.anthropic.com/ml-dsa-65`.

The developer can strip the identifier that matches the key's `algorithm`, or read the `public_key` field, which is base64 DER `SubjectPublicKeyInfo`. For ECDSA keys, existing software also works: any tlog-tiles tooling that supports ECDSA note keys accepts the string, including the Go module `github.com/transparency-dev/formats`.